Anthropic support for Claude accounts and Claude Console accounts is a written service. It runs through two channels: the support messenger and email. Anthropic does not offer phone support, video support or live chat with its Product Support team. One exception exists for Enterprise customers, who can arrange a live working session when they need one by going through their Anthropic account team.